**Q: Do quants really keep more than one Claude Code session going at once? A colleague told me that's common.**

Your colleague's description agrees with Anthropic's. The guide "The AI Investment Firm" says quantitative researchers often run several Claude Code sessions in parallel. According to the guide, the requests vary in depth: researchers ask Claude Code for quick answers, and they also ask it for long, careful analysis. The guide makes this point while describing how researchers explore and backtest signals in their firm's data and tools, a workflow in which Claude Code runs inside the research codebase, codes signals and tests them on historical data.